# Code review: cache file handling in a Python status line script for Claude Code

A status line script reads session JSON from stdin and prints the bar that Claude Code shows at the bottom of its interface. This Python script keeps git information in a temp file between runs. The submitted line was:

```python
CACHE_FILE = os.path.join(tempfile.gettempdir(), f"statusline-git-cache-{os.getpid()}")
```

**Blocking: the filename never repeats.** `os.getpid()` returns something different on every status line invocation, as `$$` does in Bash and `process.pid` does in Node.js, so no run can reuse the previous run's file.

**A fixed name is not the fix.** The filename has to be stable within one session and also unique across sessions. With a shared name, concurrent sessions in different repositories would read each other's cached git state. Use the session ID from the input:

```python
data = json.load(sys.stdin)
session_id = data['session_id']

CACHE_FILE = os.path.join(tempfile.gettempdir(), f"statusline-git-cache-{session_id}")
CACHE_MAX_AGE = 5  # seconds

def cache_is_stale():
    if not os.path.exists(CACHE_FILE):
        return True
    return time.time() - os.path.getmtime(CACHE_FILE) > CACHE_MAX_AGE
```

The function reports a stale cache in two cases: the file is absent, or its modification time lies more than `CACHE_MAX_AGE` seconds in the past.

**Requested: always write three fields.** Store the state as a single pipe-delimited line, `branch|staged|modified`. Wrap the git calls in `try`, and in the `except` branch write `||`, which covers both a directory that is not a git repository and a git command that fails. The read then unpacks three values in either case:

```python
with open(CACHE_FILE) as f:
    branch, staged, modified = f.read().strip().split('|')
```